When a first version of a fillable PDF has the right structure but lacks the company's look, the design can be refined by continuing the conversation. The user can upload the logo and brand colors and ask for both to be added, with the existing layout preserved and the style guide matched. Claude accepts design and formatting requests like this as follow-up prompts after it has generated an interactive PDF form.